**Q: I get that some mid-chat changes break the prompt cache, but is it pennies or dollars?**

At around 101,000 cached tokens it can pass a dollar for one request. These are prompt-side costs of a single Claude Messages API request at list prices, from Anthropic's October 2026 test with the 5-minute cache:

| Change | Claude Fable 5.1 | Claude Opus 5.5 | Claude Sonnet 5.5 |
| --- | --- | --- | --- |
| System prompt edit | $1.26 | $0.50 | $0.25 |
| Mid-conversation system message | $0.026 | $0.020 | $0.010 |
| Top-level effort change | $1.02 | $0.41 | $0.20 |
| Per-message effort change | $0.025 | $0.020 | $0.010 |

The system prompt edit rewrote all 101,000 tokens and the top-level effort change rewrote 81,000. The two cheap rows read the whole conversation from the cache.